When a plant user asks the Claude for Manufacturing plugin something that takes one number or one line to answer, the reply belongs in chat, since "a page wrapped around one sentence is noise." Output that will be printed, revisited, carried into a meeting or passed to a colleague calls for a page instead, for example a scored comparison, a ranked diagnosis, a morning production report or a data quality report. This test comes from the plugin's artifact style guide, `shared/artifact-style.md`.